**Q: So Brand Voice throws out everything older than a year, including our brand book?**

Not quite. The 12-month focus in the discover-brand skill of Tribe AI's Brand Voice plugin for Claude Cowork applies to operational, conversational and contextual sources. The skill searches further back than that only when it is looking for explicit brand documents such as style guides and brand books, so an older brand book is still within reach. Older material of other kinds gets marked: the skill flags any source older than 12 months that isn't ranked AUTHORITATIVE, one of the tier labels it uses in source triage, because such content may reflect outdated positioning.